An administrator who wants a complete list of the scripts Claude ran in Excel, PowerPoint, Word or Outlook might first alert on tool calls that needed no approval, meaning `tool.accept_decision` equal to `auto_accept`. In Claude for M365 telemetry that rule catches none of the scripts from "Accept all edits" or "Ask before edits" mode, even ones that edited the file. The dependable condition uses the tool's identity instead: select the `agent.tool_execution` spans in the OpenTelemetry collector whose `tool_name` is `execute_office_js`.